**`allowed_hosts` and the web tools in Claude Managed Agents**

`allowed_hosts` is the host list of a Claude Managed Agents environment, the sandbox config, under `limited` networking. It also restricts the two prebuilt web tools: `web_search`, which finds pages, and `web_fetch`, which reads a URL. When either tool is enabled, every site that it must reach belongs in this list. An `allowed_hosts` that contains no hosts leaves both tools returning no page and no search result.